**Q: I figured I could paste a verification step into any Claude Code skill, including the ones my plugins installed. That works, right?**

No. Embedding a check, which means adding it to the body of the skill that produces the work, only works on skills you can edit. Delba de Oliveira's July 22, 2026 article on Claude Code verification loops names two such kinds: skills you wrote yourself, and skills installed at project level where the SKILL.md file is under your control. Built-in skills and plugin-managed skills, the kind that get overwritten on update, are off-limits for this pattern. For those, chain instead: write your own wrapper skill that invokes the original skill and then invokes your verification skill.